# Runbook: ordering the approval wait and the one-hour token in EFS onboarding

Two timing constraints shape Enterprise Frontier Safeguards (EFS) onboarding on Amazon Bedrock. A new user profile, the record that identifies an end customer to Anthropic, needs Anthropic's approval before you continue. The application token for linking a Bedrock project lasts about an hour. Finish the wait first and request the token afterward. The code uses the Anthropic Python SDK and the AWS CLI.

**Step 1. Confirm approval.** Retrieve the profile and proceed only when `programs.efs.status` is `active`. In the C# and Go SDKs the field is `Programs.Efs.Status`.

```python
profile = client.user_profiles.retrieve(profile_id)
print(profile.programs)
```

**Step 2. Create the customer's project** with `aws bedrock create-project`, and save its ID as `PROJECT_ID` along with its ARN.

**Step 3. Request a new token for that project.**

```bash
aws bedrock start-trusted-access-program-project-application \
  --program-identifier anthropic-efs \
  --project-identifier "$PROJECT_ID" \
  --region us-east-1
```

Put the response's `applicationToken` in the `APPLICATION_TOKEN` environment variable.

**Step 4. Link while the token is valid.** The SDK offers no method for the linking endpoint, so send a custom request with `client.post`, using an Organization Admin's credential:

```python
link = client.post(
    f"/v1/user_profiles/{profile_id}/providers/aws/bedrock_workspaces",
    cast_to=object,
    body={
        "workspace_arn": project_arn,
        "application_token": os.environ["APPLICATION_TOKEN"],
    },
    options={
        "headers": {"anthropic-beta": "user-profiles-bedrock-workspaces-2026-10-21"},
    },
)
```

Here `client` is `anthropic.Anthropic()`, and `project_arn` holds the ARN from step 2, unchanged. An ID beginning with `bewo_` in the response means that the link succeeded.